The Beehiiv plugin is an entry in the Claude plugin marketplace that covers beehiiv, a newsletter, podcast and community platform. According to its listing, the plugin is for six kinds of work on beehiiv: drafting and editing posts, managing subscribers and segments, setting up automations, scheduling podcast episodes, moderating communities and reading analytics. The marketplace page offers it through an "Add to Claude" link.